**Must I enumerate every branch name ahead of time?**

Each task gets its own branch, so editing `git.allowed_push_refs` per task in self-hosted Claude Managed Agents sounds miserable.

**Answer:** One entry can cover the whole family. In `git.allowed_push_refs`, the list of branches agents can push to, an entry ending in `/` matches every branch under it:

```yaml
git:
  allowed_hostnames:
    - github.com
  allowed_push_refs:
    - refs/heads/agent/
```

With this file, a push to `agent/fix-tests` is allowed and a push to `main` isn't. Name your task branches under `agent/` and the settings stay the same from task to task.

Remember that the match is broad in both senses: agents can force push to any branch it covers and erase its history. Only your Git host can block that, so protect important branches there.